`--fork-session` changes how the Claude Code CLI resumes a conversation: the resumed session receives a new session ID, and the original ID is not reused. The flag is meant to accompany `--resume`, which resumes a session by ID or name, or `--continue`, which loads the most recent conversation in the current directory.

```bash
claude --resume abc123 --fork-session
```

This command resumes the session `abc123` under a freshly created ID.